An AI finishing its response does not make a teacher's task complete. The teacher still has to judge what is right, wrong, thin, or missing in the result, and decide what to keep, change, or throw out. Claude Academy's AI Fluency for K-12 Educators course states this principle by telling educators that they belong in the loop.